A six-person landscape design studio does most of its planning in Slack. Devon, who runs the studio, would like an AI assistant present in the conversation where the group already works, so that anyone in the thread can hand it a request.

Claude Tag, a product from Anthropic that was in beta as of September 24, 2026, is built for this. It lets a team add Claude to a Slack channel, where Claude works alongside the team. Members ask @Claude in the channel, and anything Claude posts is visible to everyone there. Claude reaches outside tools through connectors. An admin can attach connectors to the channel, and Anthropic's announcement on that date added the use of a member's personal connectors for that member's own requests, rolling out on Team plans with Enterprise to follow.